**JSON schema as the step after the tool function (Claude on Amazon Bedrock)**

A JSON schema is the description that a developer writes for a tool function once the function itself exists. In the workflow for building a tool for Claude on Amazon Bedrock, creating the function comes first and writing the schema comes next. The schema tells Claude two things: what arguments the function expects, and how to use the function properly. Its configuration can look intimidating at first, but it is straightforward once the process is understood.